**Forty leads or zero, the same reading remains**

One repository produces dozens of regex hits and another produces none, yet both teams owe the same work before relying on preserved thinking in the Claude API. On models such as Claude Mythos 5.2 and Opus 5.5+, rewriting earlier content invalidates the reasoning that follows it, so a developer must go by hand through the code that builds prompts, tools and history and that stores or replays conversations. That hand review is the required part. Running `prefix_diff.py --scan` is the part that may be left out.